**Q: Where does Anthropic's clinical trial protocol template deal with leftover samples, study leadership and safety boards?**

Those three topics sit next to each other in `FDA-Clinical-Protocol-Template.md`, an asset of the clinical-trial-protocol skill in the anthropics/healthcare GitHub repository. Section 10.1.4 is "Future Use of Stored Specimens and Data", Section 10.1.5 is "Key Roles and Study Governance", and Section 10.1.6 is "Safety Oversight". The file is a suggested format for Phase 2 and 3 trials funded by the National Institutes of Health (NIH) and conducted under a Food and Drug Administration (FDA) Investigational New Drug (IND) or Investigational Device Exemption (IDE) application. All three fall under 10.1, Regulatory, Ethical, and Study Oversight Considerations.